**Q: I work in regulatory affairs. Does the research summary from the anthropics/life-sciences clinical trial protocol skill recommend a pathway and a design, or does it only list trials?**

It makes recommendations on both. The research summary template of the clinical-trial-protocol-skill has an FDA Regulatory Pathway section with three fields: a recommended pathway (such as 510(k), PMA, De Novo, IND, NDA or BLA), the regulatory basis, meaning the rationale for selecting that pathway, and key requirements, meaning the major regulatory considerations. A separate Study Design Recommendations section gives a suggested study type (such as RCT or single-arm), a phase recommendation (Phase 1, 2, 3 and so on), primary endpoint suggestions based on similar trials, and sample size considerations, which the template describes as preliminary thoughts.